A company that launches a second self-hosted Claude Managed Agents deployment, or connects a second MCP server, can't reuse its existing Keycloak realm and must create a new one. If servers share a realm, a token obtained by one of them can be accepted by another. Keeping each realm to one deployment's agents and one MCP server with one tenant is what replaces the `resource` check that Keycloak omits for workload authorization grants.